A doctoral student has a to-do called "chapter stuff" that means nothing to him any more. It needs a clearer name, a date, a nudge so he doesn't miss it, and a place in his thesis list. He would like to fix all of this by telling Claude, without clicking through menus.

With the Taskaid connector, a personal workspace for task management and day planning in the Claude marketplace, Claude can create tasks and update them. The updates it can make are these: rename a task, edit its note, schedule it, set a reminder, move it between lists, star it, or mark it done. So the student can ask Claude to rename the task "Revise methods chapter", schedule it, set a reminder and move it to his thesis list. When the revision is finished, Claude can mark it done.